Amara is a data analyst who writes scripts but has never shipped an add-on for Claude Code. She has an idea for one and would like to be led from the rough idea to a tested, documented result, without guessing at the order of the work.

The Plugin Developer Toolkit (plugin-dev) offers a guided route for building a Claude Code plugin. With the toolkit installed, she runs one slash command:

```
/plugin-dev:create-plugin
```

This starts an 8-phase guided workflow. It walks the user through discovery, planning, design, implementation, validation, testing, and documentation. For Amara, that means the thinking about what the plugin should do comes ahead of the implementation, and the checking and write-up she was afraid of forgetting are part of the same workflow.